Jun keeps his team's AI agent on a tight memory allowance because he assumes that more room means more consumption. A colleague proposes raising the allowance, and Jun asks whether anyone has seen usage go down after doing so.

One customer has reported that. In Anthropic's announcement that 1M context was generally available for Claude Opus 4.6 and Claude Sonnet 4.6, the customer said: "We raised our Opus context window from 200k to 500k and the agent runs more efficiently — it actually uses fewer tokens overall. Less overhead, more focus on the goal at hand." The context window is how many tokens the model can hold at once, and this customer raised it to half of the available million.

The quote reflects one customer's agent, so Jun can raise his own limit and compare total tokens before and after.